The `CLAUDE.md` file at the root of `pwiz-ai`, the MacCoss Lab's repository of AI context for its Skyline software, handles environment setup and points Claude to the relevant documentation. It serves as the "lay of the land" and does not hold the expertise itself. That expertise lives in skills, which are an open format for giving agents capabilities and expertise. Brendan MacLean, Skyline's principal developer, arranged the context this way for Claude Code.